**Incident review: billing stopped for our oldest linked accounts**

This review describes a fictional scheduling product, Tidemark, that uses Linked billing, the beta Claude Platform OAuth feature through which customers pay for Claude usage from their own Claude organizations.

**What happened.** An administrator turned off operator-only authentication on Tidemark's OAuth app. With that setting off, only a customer's own access token can bill. Most accounts carried on normally, while billing ended for the eleven accounts that had linked earliest.

**Why those accounts.** All eleven had approved a single scope, the deprecated `org:billing_attribution`. That approval gives a customer no token of their own, so Tidemark had always billed them as its operator service account, the identity that its back end authenticates as. Billing of this kind lasts until one of two events: the customer's connection ends, or the app turns off operator-only authentication. The connections were untouched, and the second event was the cause.

**Why the check missed it.** Before the change, an engineer confirmed that every account row had a stored `access_token`. The check proved nothing for these accounts. The code exchange does return an `access_token` for the deprecated scope, but it isn't the customer's own access token, and it shouldn't have been stored or counted as one.

**Remedy.** The team confirmed that the app had `billing:attribution` and **Offline access** turned on and had a default workspace. Each of the eleven customers then approved the app again with the scopes `billing:attribution offline_access`, which gave them their own OAuth tokens.

**Follow-up.** Tidemark now records the scopes that each customer approved, and its readiness check reads that record instead of testing whether an `access_token` value is present.